**Five misconceptions about effort and budgets on Claude Platform**

Effort (`low`, `medium`, `high` and so on, on models that expose the parameter) scales Claude's thinking and tool-call depth. The measurements below are directional, and per-model figures shift with each release.

**"Research needs `high` effort."** Anthropic's published runs on research and knowledge work showed an almost flat curve. `high` gained nothing measurable over `medium`, which reached the same accuracy for noticeably less money. `low` lost a few points and took a third to a half off cost per task. Lower settings are faster as well.

**"A hard task justifies more effort by definition."** One deep-research benchmark scored nearly the same at `low`, `medium` and `high` even as cost per task went up. Testing each level on your own requests is the only way to learn whether added effort still improves accuracy.

**"A task budget halts the model."** A task budget is advisory. The model sees it and paces its own work, which is why it is the budget control that reduces spend. Because it steers and does not stop, check adherence on your workload. The feature is in beta, and some current models lack it.

**"Tightening a task budget is free."** In coding measurements, pass rate slipped a few points while cost per task dropped by a much larger share. The pass-rate penalty grows as the budget shrinks.

**"A spend limit makes tasks cheaper."** A Managed Agents session budget is a hard dollar stop, and a workspace spend limit is the last backstop for an entire workspace. Both bound the damage, and neither lowers per-task cost. On the Default Workspace, the workspace limit can miss some usage, Managed Agents sessions for example, and the organization's spend limit covers that usage.